If a user is refused access to a chat conversation on Claude.ai, Anthropic's Compliance API keeps a record of the denial in its activity feed. The conversation in question is given by an ID like "claude_chat_01Ab...", stored in `claude_chat_id`. The record is a `ClaudeChatAccessFailed` object, and these denials can be retrieved by filtering on the type `claude_chat_access_failed`:

```
GET /v1/compliance/activities?activity_types[]=claude_chat_access_failed
```